The test run for a Java trivia-night question generator turns red after an upgrade, with an `IllegalStateException` pointing at a setup method:

```java
HttpRequest request = HttpRequest.builder()
    .method(HttpMethod.GET)
    .build();
```

`HttpRequest` is the Claude API Java SDK's representation of an outgoing call. In v2, this code succeeded and produced a request whose `baseUrl()` was `null`. The release for API version `2026-10-21` makes the base URL mandatory, and `build()` throws `IllegalStateException` when none has been set.

One added line before `.build()` fixes the setup method:

```java
HttpRequest request = HttpRequest.builder()
    .method(HttpMethod.GET)
    .baseUrl("https://api.anthropic.com")
    .build();
```

The argument has to be a real string, because `baseUrl(String)` on the builder no longer accepts `null`. The generator's normal calls to Claude need no such fix, as requests built by the SDK already had a base URL.